**Q: Two tool search types in the Claude API. Difference?**

They differ in how Claude phrases its search of your tool catalog. In the Regex variant, `tool_search_tool_regex_20251119`, Claude builds regular expression patterns, such as `get_.*_data`, to match tools. In the BM25 variant, `tool_search_tool_bm25_20251119`, it writes queries in natural language. Either one lets Claude 4.5 and later models discover tools and load them on demand. You select a variant through the entry you add to the `tools` list.

Regex:

```json
{
  "type": "tool_search_tool_regex_20251119",
  "name": "tool_search_tool_regex"
}
```

BM25:

```json
{
  "type": "tool_search_tool_bm25_20251119",
  "name": "tool_search_tool_bm25"
}
```